**"Virtual Agent" and its legacy names in Zoom samples**

"Virtual Agent" is the name that Zoom's current docs and product naming use, according to the versioning and drift reference of the virtual-agent skill in the partner-built Zoom plugin (GitHub repository anthropics/knowledge-work-plugins). The reference files this point under naming drift, because the sample repo has not fully adopted the current name. Three legacy terms still appear in it:

```
virtual-assistant
liveSDK
ZMLiveSDKWebviewController
```